An engineer moved from the research group to the platform group in the middle of the month. Ilse, who allocates Claude Enterprise token usage to departments, has been joining exports against today's staff list and fears the engineer's whole month lands on one team.

Her integration uses the legacy `GET /v1/organizations/analytics/usage_report` endpoint with a `read:analytics` API key. Its `rbac_group_ids[]` filter selects usage attributed to specific RBAC groups and accepts either tagged group IDs (`rbac_group_...`) or bare group UUIDs. A row matches when the user belonged to any listed group on the UTC day the usage occurred. Filtering on the research group thus returns the engineer's usage for the days of membership in that group.

Usage with no group attribution never matches, so Ilse will not find it through this filter. For new integrations, `GET /v1/organizations/analytics/usage` is the endpoint to use.